Two places in a Zoom app's settings supply the credentials for a Realtime Media Streams (RTMS) server. App Credentials holds the client ID and the client secret, and Feature → Webhook holds the webhook token. In the RTMS quickstart of the Zoom plugin for Claude, those values go into a `.env` file, the first two as `ZOOM_CLIENT_ID` and `ZOOM_CLIENT_SECRET` and the webhook token as `ZOOM_SECRET_TOKEN`:

```bash
ZOOM_CLIENT_ID=your_client_id
ZOOM_CLIENT_SECRET=your_client_secret
ZOOM_SECRET_TOKEN=your_webhook_token
```